The default workspace exists in every Claude Console organization, the kind of organization for building with the Claude API. A workspace is where a request to Claude runs. More workspaces can be added beyond the default, such as one for each team or environment, and an added workspace can have its own members and its own spend and rate limits.